**`request_uri` rules in Claude Platform OAuth linked billing**

A `request_uri` is the value that your app creates through a pushed authorization request before it sends a person to approve a link in Claude Platform OAuth linked billing (beta). Two limits apply to it: it works once, and it expires 10 minutes after creation. If either limit is broken, the approval page shows an error. The browser stays there and is not returned to your app, so your redirect URI receives nothing at all, not even an error parameter.